Long replies sent through the iMessage channel plugin for Claude Code are broken up to keep them readable, not because iMessage caps message length, which it does not. The default threshold is 10000. A split can either fall right at that limit, with the value `length`, or favor paragraph boundaries, with the value `newline`. In `~/.claude/channels/imessage/access.json`, the threshold is the key `textChunkLimit` and the strategy is the key `chunkMode`.

```jsonc
// Split threshold. No length cap; this is about readability.
"textChunkLimit": 10000,

// length = cut at limit. newline = prefer paragraph boundaries.
"chunkMode": "newline"
```